The office coordinator at an architecture studio wants every newly booked Zoom call to appear on the studio's shared planning board, with its title, time and length. The developer she asks looks for the moment of booking.

That moment is the Zoom WebSocket event `meeting.created`, which is triggered when a meeting is scheduled. The WebSockets event reference in the partner-built Zoom plugin (Anthropic's knowledge-work-plugins repository) shows this sample `payload.object`, the event-specific part of the message:

```json
"object": {
  "id": 1234567890,
  "uuid": "abcdefgh-1234-5678-abcd-1234567890ab",
  "host_id": "xyz789",
  "topic": "Weekly Team Sync",
  "type": 2,
  "start_time": "2024-01-25T10:00:00Z",
  "duration": 60,
  "timezone": "America/Los_Angeles"
}
```

The sample has eight fields: `id`, `uuid`, `host_id`, `topic`, `type`, `start_time`, `duration` and `timezone`. For the board, the developer takes the title from `topic`, the time from `start_time` and `timezone`, and the length from `duration`.